# A pairing session on two tokens and a refusal

*Two engineers are debugging a client that sends the `resumption-2026-10-08` beta header for Resumable Messages on the Claude API.*

**Junior:** My retry has a token, yet I get a 400 with `resumption_token_required`.

**Senior:** Which token is it?

**Junior:** A fallback credit token.

**Senior:** That isn't a resumption token. A fallback credit token is produced by a request that didn't use Resumable Messages, so send its retry without `resumption` too.

**Junior:** A second log line shows the same code, and no credit token is involved.

**Senior:** Look at how `messages` ends. With no token, the API returns that code if the last piece is a server tool call, a server tool result, or an incomplete `thinking` block. On a message thread, a continue request from a paused response triggers it when it has no token and `messages` is empty. Send the token. If you don't have one, continue without it.

**Junior:** I have none, so I'll add a `user` message asking Claude to continue. The turn was refused and has two `tool_use` blocks. Should I run them?

**Senior:** No. After a refusal you don't execute the calls. Answer them with error results. The `tool_result` blocks go first in the `user` message, one for each `tool_use` block other than skipped calls.

**Junior:** What terms cover this feature?

**Senior:** It's a beta. It's provided under our agreement with Anthropic, such as the Commercial Terms of Service, together with the Beta Services section of the Service Specific Terms.